The Delete Connector Request Block endpoint of the Claude API (`DELETE /v1/organizations/connector_request_blocks/{directory_connector_id}`) answers `404` when the directory connector named in the path is not blocked. This includes the case where the connector once had a Connector Request Block and that block was already removed. Sending the same delete a second time therefore returns `404` rather than another success. The endpoint is in the beta Connectors API, which only Claude Enterprise organizations can use, and only if HIPAA readiness is not enabled.